A row named **Push when Claude decides** shows up in Claude Code's `/config` menu, provided that feature-flag fetching is turned on. When feature-flag fetching is off, you will not see it. The row governs whether Claude may send a push notification to your phone on its own judgment, for instance after a long task completes. Its counterpart in a settings file is the key `agentPushNotifEnabled`.